**Where a conversation lives after a fallback on Claude Platform**

A refusal is a request that a Claude model declines. A fallback sends that request to another model, called the fallback model, which answers in place of the model that was first requested. The decision does not end with that one answer, because the conversation usually has more turns, and each of them must go to some model.

The rule is that later turns stay on the model that answered. Suppose a request for Claude Opus 5.5 is refused and `claude-opus-5`, one of its permitted fallback models, produces the reply. The user's next message belongs on Claude Opus 5, not back on Claude Opus 5.5.

Claude Platform has two built-in ways of falling back, and each follows this rule through its own mechanism:

- **Server-side fallback** holds the conversation on the answering model by means of sticky routing.
- **Client-side fallback** achieves the same result through its fallback state.

The names are easy to swap, so it helps to tie each to its side: sticky routing is the server-side mechanism, and fallback state is the client-side one. Both serve a single goal, which is that the model that took over the refused turn also handles the turns after it.

Both built-in methods also take care of earlier `thinking` and `redacted_thinking` blocks on the retry. No permitted fallback model can read the thinking of the model that declined. In the example, Claude Opus 5 therefore answers without the reasoning of Claude Opus 5.5. The API drops the blocks that a model can't read, returns no error for them, and doesn't bill them.